**Our DBA wants a connection count. Is it the same on Compose and Kubernetes?**

*We're taking self-hosted Claude Managed Agents off PgBouncer transaction mode ahead of 0.20.0. I remember 29 per server from a Compose trial, but we now run two servers on Kubernetes.*

The figure depends on the platform. Docker Compose needs 29 connections for each server, and Kubernetes needs 58 for each server. Two Kubernetes servers therefore need 116.

That allowance must exist in the database and also in any pool in front of it, so raising just one limit isn't enough if you keep PgBouncer in session mode. Have the limits in place before you switch, whether you're moving to a direct connection or to session mode.